**Q: What's the exact command to run Claude Enterprise MCP tunnel setup on Docker Compose, and how do I know it worked?**

Work from the deployment directory on the first host. When setup needs a token, or you got a new setup token, run this and paste the token at the prompt:

```bash
(
  printf 'Setup token: '; read -rs API_TOKEN; echo
  export API_TOKEN
  docker compose run --rm -T -e API_TOKEN setup </dev/null
)
```

When no token is needed, as with your own certificate authority (CA), the shorter form is enough:

```bash
docker compose run --rm -T setup
```

Setup writes its CA and the proxy's server certificate into `data/`, and a CA it finds there is kept. A passing run ends its log with `init completed successfully`. Research preview tunnels in claude.ai need release 3.0.0 or later.